**I keep seeing `expansion-update` in the employment-legal plugin. What does it actually do, and when would I run it?**

`expansion-update` is a skill in the employment-legal plugin of Anthropic's claude-for-legal GitHub repository. It brings an in-progress international expansion project up to date. The project's work items are kept in an expansion tracker, and the skill returns to that tracker and updates item status based on what has happened since the last session. As it goes, it recalculates which items are now unblocked, flags anything overdue and surfaces the next priorities.

Run it when work has happened since your last session and the tracker needs to reflect the current state. For example, you might have engaged outside counsel or made a decision that other items were waiting on.